Deciding which product fix to make first can be based on the number of users each fix would recover. A weekly standing job for Claude produces such a ranking: each Monday, Claude sets users who converted against users who dropped off and orders the fixes by users recovered. The Claude marketplace listing for the Fullstory connector suggests this scheduled task under the name "opportunity engine."